**Q: My user profile code reads `relationship`, but that field disappeared when I bumped the Anthropic TypeScript SDK. What replaced it, and what else changed for user profiles around then?**

`access_type` replaced it. Version 0.123.0 (2026-09-01) removed `relationship` from beta user profiles in favor of `access_type`, and it added `external_user_onboarded_at` in the same change.

Two more releases that month touched user profiles. Version 0.125.0 (2026-09-10) added the `user-profiles-2026-09-04` beta value and added `external_user_details` to user profiles. Version 0.126.0 (2026-09-15) added a `workspace_id` parameter to the user profiles methods.